**Is there a size at which a project gets too big to delete through the Compliance API?**

Session count can get in the way. In the new projects experience, a project with more than 5,000 sessions can be refused by the Delete project endpoint. The refusal comes as 409 Conflict, and nothing is deleted. It is the same kind of response that a Claude Enterprise organization gets when a session blocks the delete, such as the session of a thread connected to the owner's computer.

Refusal above 5,000 sessions is possible, not certain. It is also separate from the case in which a project with many sessions takes several calls to delete and loses some sessions before a 429 or a 503 with no error code.